The call is right there in `messages`, its `id` equals the result's `tool_use_id`, and yet the Claude Messages API refuses the result. In that situation the call was never async: its first `tool_result` was final, perhaps because it had no `status`, and the refused block is a second answer. Removing the late result repairs the request. The 400 error that prompts this search for a matching `tool_use` block reads ``unexpected `tool_use_id` found in `tool_result` blocks``.